A private equity associate is evaluating a company his fund might buy largely with borrowed money. Before Monday he has to estimate what it is worth, project its results and compare it with similar businesses.

Rogo, the Claude-powered finance research platform on the Claude Marketplace, lists developing financial models among the things it does. According to the listing, it generates DCFs (discounted cash flow models), LBOs (leveraged buyout models), merger models, operating models, trading comps, transaction comps and forecasts. Comps are comparisons with similar companies or deals. For the associate, the LBO fits the debt-funded purchase, the DCF addresses valuation, an operating model and forecasts cover projected results, and trading comps and transaction comps handle the comparison with peers and past deals.